**Q: BI vendors have promised self-serve analytics forever. Did anyone at Descript say Claude Tag delivered it out of the box?**

Not out of the box. Jen Huhn, monetization PM at Descript, did say she saw self-serve achieved, but she tied it to the context the company supplied. Her words in Anthropic's November 2026 Claude Tag guide for startups were: "The promise of business intelligence has always been self-serve for business users. I’d never seen it actually realized until we had Claude Tag set up with immense context for our data." Claude Tag is the product in which teammates tag @Claude in Slack, and Descript is an AI-powered video editing platform.